"n further trials, listed in the parameter page" is the note Claude writes when it removes weightless rows from a table while condensing a trial forecast report. The same deletion step keeps only the most complete of any duplicated tables and removes a figure if another already conveys its takeaway. It also strips captions that run past one sentence, meta-commentary, throat-clearing, background familiar to a specialist, and restatements of things said earlier or in another part. These deletions make up step 3 of the condense_part prompt in Anthropic's Clinical Trial Forecast skill.